A telecom analyst at a logistics company wants to manage the countries staff can dial. Some settings apply company-wide, some per site, some per person, and some to common areas. She needs to know whether one set of permissions handles all of these.

Zoom Phone's Outbound Calling scopes are split into four levels in the Zoom plugin's granular OAuth scopes reference, part of anthropics/knowledge-work-plugins. Each level has its own resource name inside the scope string:

- Account: `outbound_calling_rule`, with `list_outbound_calling_rules` used for reads
- Site: `site_outbound_calling_rule`
- User: `user_outbound_calling_rule`
- Common area: `common_area_outbound_calling_rule`

Adding an exception rule for a site, for example, is listed with `phone:write:site_outbound_calling_rule:admin`, while adding one for the account is listed with `phone:write:outbound_calling_rule:admin`. The account level is the only one whose read scope uses a different resource name from its other scopes.